Publishing is the step that moves a Linked billing app (part of the Claude Platform OAuth beta) out of testing. A new app accepts links only from the test users that you name. To let any eligible customer link an organization, you prove your domain and publish the app, and Anthropic then reviews it. There is one exception to the review: an organization that Anthropic invoices for its API usage has its app skip it.